A weather-data company prototyped its alert setup in Python with Anthropic's SDK and is now porting the script to shell commands that call the HTTP API directly. The developer copies the paths and bodies and wonders what else the SDK was adding.

One addition is the beta header. Organization webhooks, which send events about your organization to URLs you register, are in beta on the Claude API. Every Admin API request under `/v1/organizations/webhooks` needs the header, whether it lists, creates, gets, updates or deletes an endpoint, or replaces a signing secret:

```http
GET /v1/organizations/webhooks
anthropic-beta: webhooks-2026-10-07
```

Both the SDK and the CLI send it for you, which is why the Python prototype never mentioned it. Hand-written requests must set it themselves, alongside a credential such as an Admin API key.